**`environment.yaml` in the Managed Agents MCP server**

`environment.yaml` is the file that defines the environment for the Managed Agents MCP server in anthropics/claude-quickstarts. In Claude Managed Agents, Anthropic's hosted runtime for stateful, tool-using agents, an environment is the sandbox that is defined once alongside an agent and then used in sessions. The environment described in the file is created with the `ant` CLI. The inline `--config` command from the old `cma-mcp` version in claude-cookbooks is gone.